One shared working directory for tool calls is the mark of a particular layout for self-hosted Claude Managed Agents workers (beta). In that layout no fresh sandbox is launched when a session is claimed; the worker that took the session from the queue also executes its tool calls. The name for this choice of where sessions run is in process.